An internal tools developer is writing an invoice parser for a retail group. Its product-description service runs on Claude Platform on AWS, and its HR chatbot runs on Claude in Microsoft Foundry. The first draft loops over one expected row per model and finds nothing to match. Neither bill is laid out that way. Claude Platform on AWS bills through AWS Marketplace in Claude Consumption Units (CCUs), an invoicing unit priced at $0.01 USD each, and the AWS bill shows a single CCU line item. Claude in Microsoft Foundry bills through the Azure Marketplace in the same unit, and the Azure bill also carries one CCU line item. The parser should look for one CCU line on each bill and multiply its quantity by $0.01 to get the fees in dollars.